When a general instruction should be considered in every conversation a person has with Claude, it needs to be stored at the account level. The setting for this is Instructions for Claude. Because text added there carries into all conversations, it suits guidance that the user wants everywhere. Guidance meant for one project alone fits project instructions, which apply only to chats within that project.